Requiring confirmation for shell commands alone, while everything else in the agent toolset proceeds unchecked, takes two settings in Claude Managed Agents (beta). First, make `always_allow` the toolset default. Second, add a `configs` entry that places `bash` under `always_ask`, the policy that holds each call until you approve it. Both belong in the `tools` argument at agent creation, shown here with the Python SDK:

```python
agent = client.beta.agents.create(
    name="Coding Assistant",
    model="claude-opus-5-6",
    tools=[
        {
            "type": "agent_toolset_20260401",
            "default_config": {"permission_policy": {"type": "always_allow"}},
            "configs": [
                {"name": "bash", "permission_policy": {"type": "always_ask"}},
            ],
        },
    ],
)
```